`/build-zoom-meeting-app`, a skill in the partner-built Zoom plugin for Claude, names three common mistakes in Zoom meeting integrations. Besides using the Video SDK for normal meeting embeds, it flags two others: "Mixing resource-management APIs into the core join flow without reason" and "Skipping platform-specific SDK constraints until too late." One concerns what goes into the flow for joining a meeting, and the other concerns when a platform's SDK constraints get attention.